# Worked example: refactoring a payments module in Claude Code Desktop

Dana has a Max subscription and works in the **Code** tab of the Claude desktop app, known as Claude Code Desktop. She wants to split a long file, `payments.py`, into smaller modules.

Because the refactor is large, she begins in **Plan**, the permission mode in which Claude proposes an approach before it starts the work. A permission mode is the setting for how much Claude does without asking. Her prompt uses the `@filename` syntax, which pulls a specific file into the conversation and gives Claude more context to work from:

```
Split @payments.py into smaller modules
```

Dana reads the proposal and considers how closely to supervise the edits. **Manual** mode would have Claude ask before each file edit or command. She prefers faster iteration, so she uses **Accept edits**, where Claude auto-accepts file edits.

Partway through, she notices a module name she dislikes. She types "call that module `refunds` instead" and presses **Enter**. The correction is sent without stopping the action that is running. Had Claude been heading somewhere she wanted halted at once, she would have clicked the stop button, which interrupts immediately.

When the edits land, a change indicator in the style of `+12 -1` appears. Dana clicks it, opens the diff view, and reads the modifications file by file. On one line she comments that a function belongs in a different module. Claude reads the comment and revises, and she commits after that.